People who chat with Claude Sonnet 5 on claude.ai or in one of the Claude apps are talking to a model that runs with a system prompt, a set of instructions supplied to it on those surfaces. That text is public. A developer curious about its wording can read it in the release notes of Claude Platform, which carry a system prompt page specific to Claude Sonnet 5 at https://platform.claude.com/docs/en/release-notes/system-prompts/claude-sonnet-5. The stated scope of the published prompt is claude.ai and the Claude apps.